**Q: If I call `mcp.run()` with no arguments in FastMCP, I get stdio, don't I? And what's the alternative?**

That's right: stdio is the default. The Python guide in Anthropic's mcp-builder skill (anthropics/skills repository) lists two main transport mechanisms for FastMCP, the high-level framework in the official MCP Python SDK. The first is stdio, for local tools, and the second is Streamable HTTP, for remote servers:

```python
# stdio transport (for local tools) - default
if __name__ == "__main__":
    mcp.run()

# Streamable HTTP transport (for remote servers)
if __name__ == "__main__":
    mcp.run(transport="streamable_http", port=8000)
```

In the guide's example, Streamable HTTP is selected by passing `transport="streamable_http"` to `mcp.run`, along with a port of `8000`.